**Reaching a host behind a bastion from Claude Desktop**

Some hosts sit behind a bastion, and a Claude Desktop SSH remote session needs a route through it. The route is written in the host's `~/.ssh/config` entry, and the right setting depends on which SSH client connects. Devices that connect with the app's built-in SSH client need a `ProxyCommand`. On devices that connect with their own OpenSSH client, an administrator can use that setting or `ProxyJump`, which is limited to the OpenSSH client.